**My newest user message is all tool results. Where does the elapsed-time marker fit?**

*I'm adding a running clock like `[elapsed 252s]` to my Claude API agent loop. Most turns only return tool output, so I'm unsure where to attach it.*

The placement that Anthropic describes for this technique, measured on Claude Opus 5.5, depends on what the newest `user` message holds.

On the first request, the clock gets its own text block, placed after the task.

When the message carries tool results, you append the clock to the text of the last tool result, with a blank line before it. That result's text then ends like this:

```text
<output of the last tool>

[elapsed 252s]
```

Either way, the elapsed seconds sit at the end of the newest `user` message before the request is sent.